`formatValue`, the formatting helper in the build-dashboard skill of Anthropic's data plugin (knowledge-work-plugins), abbreviates large values in its `'currency'` and `'number'` formats. Values of 1e6 or more are divided by 1e6 and shown with one decimal and `M`; values of 1e3 or more get one decimal and `K`. Below that, currency prints as `$` plus `toFixed(0)` and numbers use `toLocaleString()`. Currency output always starts with `$`.

```javascript
case 'currency':
    if (value >= 1e6) return `$${(value / 1e6).toFixed(1)}M`;
    if (value >= 1e3) return `$${(value / 1e3).toFixed(1)}K`;
    return `$${value.toFixed(0)}`;
```